**`/goal clear` and its equivalents in Claude Code**

`/goal clear` removes an active goal in Claude Code before its condition has been met. A goal is a condition set with `/goal` that keeps Claude working across turns. Five other arguments do the same thing as `clear`: `stop`, `off`, `reset`, `none`, and `cancel`.

```
/goal clear
```

Sending `/goal` with no argument is different: it shows the current or most recently met goal instead of removing anything.